Files that users add to Claude Code sessions can show up in the Compliance API feed at `GET /v1/compliance/activities`, though some additions leave no entry, so the feed is not a full inventory of them. An entry gives the session in `session_id` and, when the size is known, the byte count in `size_bytes`. Its type is `ccr_session_file_added`, as in this excerpt:

```json
{
  "type": "ccr_session_file_added",
  "session_id": "cse_01HX...",
  "size_bytes": 2048
}
```